`fetchLogo` implements the two-tier local logo pipeline in Step 6 of S&P Global's funding-digest skill (anthropics/financial-services), which makes a logo for each company featured in the key takeaways or notable deals. It tries the `simple-icons` npm package first through the skill's `findSimpleIcon` helper and reports source 'simple-icons'; otherwise it draws an initial-based logo with `sharp` and reports 'initial-fallback'.

```javascript
async function fetchLogo(companyName, outputDir) {
    const fileName = companyName.toLowerCase().replace(/[\s.]+/g, '-') + '.png';
    const outPath = path.join(outputDir, fileName);

    // Tier 1: Try simple-icons
    const icon = findSimpleIcon(companyName);
    if (icon) {
        await simpleIconToPng(icon, outPath);
        return { path: outPath, source: 'simple-icons' };
    }

    // Tier 2: Generate initial-based fallback
    await generateInitialLogo(companyName, outPath);
    return { path: outPath, source: 'initial-fallback' };
}
```